**Who can actually use Claude Approvals? Is it open to every plan?**

Not every plan. Claude Approvals, the GitHub pull request check that reports who still has to approve, is in public beta for Claude organizations on Team and Enterprise plans, as part of Claude Ship. It works on github.com, and that includes GitHub Enterprise Cloud.

Compliance settings narrow eligibility further. Approvals is not available when Zero Data Retention is enabled, when the HIPAA configuration is applied, or with customer-managed encryption keys (CMEK). Organizations with FERPA or Access Transparency settings can't start Approvals. Check both your plan and these settings before you add a policy file to a repository.